**Reminders that apply to one turn only**

An application on Claude Platform may add a short system reminder on every turn and want those reminders not to pile up. With the beta header `mid-conversation-system-clear-at-2026-08-21`, a `role: "system"` message placed mid-conversation can be limited to the turn in progress. It remains in the history after that turn but costs no tokens, and both the prompt cache and subsequent thinking blocks stay valid. The field that does this is `clear_at: "next_user_message"`, and messages that use it are called turn-scoped system messages.